A two-person team runs a podcast show-notes generator on Claude Models on Google Cloud (Google managed). The project still calls Claude Opus 4, which is deprecated, as `claude-opus-4@20250514`. One developer has started searching files by hand for old model strings and is not confident he has found them all.

He can hand the work to Claude Code, which can migrate a project's code to a newer model. In Claude Code, he enters this command:

```text
/claude-api migrate this project to the latest Claude Opus model
```

Two platform conditions matter for the upgraded project. Regional endpoints, which send requests to one named region such as `"us-east5"`, serve only Claude Sonnet 4.6 and earlier models, so a newer model needs a global or multi-region endpoint. Calls to Claude Opus 5.6 also need a Google Cloud project with data sharing turned on or zero data retention approved for that model; otherwise, requests return a 403 error.